Performance and availability are best served on the Claude API by letting inference run in any available geography. That behavior is the API's default and corresponds to `inference_geo: "global"`. When inference must instead stay entirely on US-based infrastructure, the request should carry `inference_geo: "us"`. Either value is sent on a Messages API call to a Claude 4.6 or later model.